Would it hurt to let the certificate step run on every deploy, just to keep things fresh? A developer at a sports-league scheduling app asks this about the Argo CD stack that links Claude to the fixtures server, which uses the company's own certificate authority (CA).

It can hurt. In a Claude Enterprise MCP tunnel stack, the setup component has no way to check your CA or your domain against the tunnel. If someone edits the CA's Secret or the `tunnel.domain` value and a full sync then runs setup, pods that are already running can receive a certificate that the tunnel doesn't trust. For that reason, an install with its own CA sets `setup.skip: true` in the chart values after the first sync, syncs again, and leaves the value at `true` for routine syncs.